# Worked example: a first day on Claude Desktop v20.24353.0

A developer named Priya updates her Windows PC to Claude Desktop v20.24353.0. That version came out on 2027-01-05 and bundled Claude Code 2.1.359. Four of its changes affect her day.

She begins by sending a message with a folder. The app asks about folder access, she presses Enter, and the folder is allowed. Before this release, the same keystroke on Windows canceled and left the message unsent; the release made Enter allow the folder on Windows and on macOS.

Next she opens a Code session, which doesn't start. A notice names a settings file that turns the sandbox on, and she finds a comma missing in it. The release introduced this refusal for mistakes that could hide the sandbox's limits, so she corrects the named file.

In the afternoon the app suffers three graphics crashes in quick succession, and hardware acceleration is then off. The release added that response on most Windows PCs. When she wants acceleration again, she unchecks Help > Troubleshooting > Disable Hardware Acceleration.

Finally she plans to use Continue in cloud on a public repository. Her working copy holds two unpushed commits and one edited file that she hasn't committed. For public repositories, the release changed the starting point: Claude starts in the cloud from what is on GitHub, and neither uncommitted changes nor unpushed commits come along. Claude needs all of this work, so she commits the edit and pushes everything before she continues in the cloud.